Rafael administers his company's AWS account. A colleague asks him for whatever credentials are needed to blank out an entry in an agent's memory history on Amazon Bedrock, and which host to call.

The request in question is Redact a Memory Version, a beta endpoint of the Claude API on Amazon Bedrock. Anthropic's example sends it to the regional host `https://bedrock.$AWS_REGION.amazonaws.com` and authenticates it with AWS SigV4 request signing for the `bedrock` service. Three credentials are involved: an AWS access key ID, a secret access key, and a session token, which travels in the `x-amz-security-token` header. In curl, the authentication options are:

```bash
--aws-sigv4 "aws:amz:$AWS_REGION:bedrock" \
--user "$AWS_ACCESS_KEY_ID:$AWS_SECRET_ACCESS_KEY" \
-H "x-amz-security-token: $AWS_SESSION_TOKEN"
```

Rafael supplies those three values plus the region. The same `$AWS_REGION` appears in both the host name and the signing string.